**Q: Which kinds of search can a Claude Managed Agent run against MongoDB Atlas?**

The MongoDB Atlas cookbook for Claude Managed Agents demonstrates four retrieval patterns and lifts them into the agent's custom tools:

- Vector search for semantic matches, with `$vectorSearch`.
- Full-text search for keywords, with `$search`.
- A hybrid of those two, fused with reciprocal rank fusion (RRF), with `$rankFusion`. This stage needs MongoDB 8.0 or later.
- Graph traversal for relationships, with `$graphLookup`.

All four work over the same documents, and those are also the documents that the agent reads, writes and persists its decisions to. The pipeline builders are written inline in the Python notebook as building blocks that you can lift into your own agent.